**When does the reference loop return?**

*Terse one: normal exit conditions for Anthropic's Python custom tool loop on Claude Managed Agents (beta)?*

There are two. First, `(await sessions.retrieve(session.id)).status` is `"terminated"` when it connects. Second, the turn is done:

```python
case "session.status_idle":
    done = event.stop_reason.type != "requires_action"
case "session.status_running" | "user.message" | "user.define_outcome":
    done = False
```

So the turn counts as done after a `session.status_idle` with any stop reason except `requires_action`, provided that no `session.status_running`, `user.message` or `user.define_outcome` follows it. On the way out, the loop cancels every remaining task. Send your `user.message` before starting the loop, because it reads the history first and ends at once if the last turn there is over. It needs Python 3.11+ and `anthropic` 2.19.0+.